**`quickdesign video concat`**

`quickdesign video concat` joins the rendered segments at the end of the QuickDesign UGC video pipeline. All segments share 1080×1920, 24fps, H.264 and AAC, so the pipeline describes the concat as mux-only with zero quality loss. If a segment was forced to a different resolution, such as a 720p fallback caused by a credit shortage, the `concat` filter with re-encode is used instead.

```bash
quickdesign video concat <seg1.mp4> <seg2.mp4> <segN.mp4> -o <final.mp4>
# OR raw ffmpeg fallback:
# printf "file '<seg1.mp4>'\nfile '<seg2.mp4>'\n…\n" > /tmp/concat.txt
# ffmpeg -y -f concat -safe 0 -i /tmp/concat.txt -c copy <final.mp4>
```